# Troubleshooting: a credential submitted through a provisioning link takes no traffic

**Symptom.** A teammate used a provisioning link (the one-time link an organization owner issues for adding a credential to a Claude Code agent proxy profile), yet requests do not use the new credential.

**Likely cause.** Submitting does not activate anything. It creates the credential alongside a disabled rule, and the credential takes traffic only once an organization owner enables it. Rule modes are `"enforce"` (applied), `"shadow"` (only observed), `"disabled"` (switched off) and `"unspecified"`. Mode is separate from a rule's `action`, which is `"allow"`, `"deny"`, `"require_approval"` or `"unspecified"`. Both fields are reported on `ccr_agent_proxy_rule_created` activities.

**Checks in the Compliance API feed.** Request the two relevant types:

```http
GET /v1/compliance/activities?activity_types[]=ccr_agent_proxy_provisioning_link_submitted&activity_types[]=ccr_agent_proxy_provisioning_link_enabled
```

1. Find the `ccr_agent_proxy_provisioning_link_submitted` activity and note its `credential_id`, `link_id` and `profile_id`. A `ccr_agent_proxy_credential_created` activity also exists for the same submission, but it does not mean that the credential is live.
2. Look for `ccr_agent_proxy_provisioning_link_enabled` with the same `link_id`. It confirms that an owner flipped the rule named in `rule_id` to enforce, and it repeats `credential_id` and `profile_id`. Page until `has_more` is `false` before deciding that it is missing.
3. If the credential was enabled, reread the submission. `credential_type` gives the kind of credential, for example `"bearer"` or `"basic"`, and the optional `host_constraint` array lists the host name patterns the credential may be sent to. Compare those patterns with the host being called.

**Who to ask.** The actor on the enabled activity is the owner who approved it. The teammate who supplied the credential is the actor on the earlier submitted activity.